**Q: My Go call to Claude compiles, which is great, but now what? How do I know it worked, and where's the answer hiding?**

`client.Messages.New` in the Anthropic SDK for Go hands back two values, a message and an error. Test the error first with `err != nil`, and read the reply from `message.Content` only after that check passes:

```go
message, err := client.Messages.New(context.TODO(), anthropic.MessageNewParams{
	MaxTokens: 1024,
	Messages: []anthropic.MessageParam{
		anthropic.NewUserMessage(anthropic.NewTextBlock("What is a quaternion?")),
	},
	Model: anthropic.ModelClaudeOpus5_6,
})
if err != nil {
	panic(err.Error())
}
fmt.Printf("%+v\n", message.Content)
```

In this example a failed call stops the program with the error's text, and a successful one prints Claude's reply by formatting `message.Content` with `%+v`.